**Reading user activity beyond the first page**

A response about per-user activity holds 100 results per page unless a different size between 1 and 1000 is requested. To continue, take the value of `next_page` from the response and send it back unchanged, since the cursor is opaque. The procedure is identical whether or not rows are grouped. The page size goes in `limit` and the cursor goes in `page` on List User Activity, `GET /v1/organizations/analytics/users`, a beta Claude API endpoint that needs a Claude Enterprise plan and a `read:analytics` key.